# Migration notes: what operators pick up when leaving `cloud`

Moving a Claude Managed Agents (beta) environment from `config.type: "cloud"` to `"self_hosted"` leaves the agent loop with Anthropic and shifts tool execution to a worker that you run. Four operating habits come with the move.

**Read worker logs for memory trouble.** Anthropic mounts memory stores in a cloud container. In a self-hosted sandbox the SDK worker (Python, TypeScript or Go) downloads and syncs them, and it logs mount and background-sync failures instead of reporting them to the session. An unmountable store at claim time causes the worker to fail the work item. From the session's side, that looks like `idle` status, a `requires_action` stop reason and no error event.

**Collect tool spans from the worker.** OpenTelemetry spans for tools that the sandbox runs originate in the SDK environment worker's process, nested under a single `anthropic.environment.work` span for each work item. The API contributes no tool spans for these tools. The worker emits them once it has a tracer provider registered and the sandbox can reach the backend.

**Watch the work queue.** Workers long-poll a queue, and two REST endpoints expose it:

```
GET  /v1/environments/{id}/work/stats
POST /v1/environments/{id}/work/{work_id}/stop
```

The first reads queue statistics and the second halts one work item. Each request carries `x-api-key` and the `managed-agents-2026-04-01` beta header.

**Keep the API key off the worker host.** It is tempting to run those requests next to the worker, but setting `ANTHROPIC_API_KEY` there places an organization-scoped credential where agent tool calls can reach it. Send them from a different machine.